**Q: Is there a user-oriented usage or cost report in the Anthropic Python SDK? `analytics.users` seems to be about activity, which isn't what finance is asking for.**

There are two such methods in the beta analytics namespace. For usage, call `client.beta.organization.analytics.user_usage_report.list(**params)`. It sends GET /v1/organizations/analytics/user_usage_report and returns `SyncReportPageCursor[BetaAnalyticsUsageUsersItem]`. For cost, call `client.beta.organization.analytics.user_cost_report.list(**params)`, which sends GET /v1/organizations/analytics/user_cost_report and returns `SyncReportPageCursor[BetaAnalyticsCostUsersItem]`.

You're right that `analytics.users.list` is something else: it returns `SyncPageCursor[BetaAnalyticsUserActivity]`. When writing type hints, note that the word order flips between method and type. The method is `user_cost_report`, but its items are `BetaAnalyticsCostUsersItem`.